Oracle AI Data Platform Workbench Databricks Migrator, according to Oracle's listing in the Claude plugin marketplace, both plans and executes automated migrations. The direction is from Databricks to Oracle AI Data Platform (AIDP). Four kinds of assets are named as covered: notebooks, jobs, schedules and catalog DDL (data definition language, the statements that define catalog objects).